**Matching a file on disk to the certificate on a tunnel**

Rafael, a security engineer, has inherited a folder of CA certificate files from a colleague who moved teams. He wants to confirm which file is the one attached to a particular tunnel, using a short value he can compare rather than trusting file names.

The Anthropic Terraform provider (public beta) supplies such a value. Its `anthropic_beta_tunnel_certificate` data source has a read-only String attribute, `fingerprint`, which is the lowercase hex SHA-256 fingerprint of the certificate's DER encoding.

```hcl
data "anthropic_beta_tunnel_certificate" "check" {
  certificate_id = "tcrt_..."
  tunnel_id      = "tnl_..."
}
```

After this lookup, Rafael reads `fingerprint` and computes his own value for each file in the same way. Three details have to agree for the strings to match: the hash is SHA-256, it is taken over the DER encoding of the certificate, and it is written as hexadecimal in lowercase.